Where a picture lives decides how a TypeScript program hands it to the Claude API for vision. A picture that is already hosted online can be referenced by its address, while a file on disk is encoded and carried inside the request. The choice is written in the image block's `source` object: hosted images use `type: "url"`, and embedded ones use `type: "base64"`.

```typescript
const hostedSource = { type: "url", url: "https://example.com/image.png" };
const localSource = { type: "base64", media_type: "image/png", data: imageData }; // imageData: base64 text
```

Either object becomes the `source` of a `type: "image"` block.